An IT reviewer has to approve running a legal team's background agent on a server, and he asks two things: does it behave differently from the plugin the lawyers already use, and what does the deployment actually do? In Claude for Legal, each template sits under `managed-agent-cookbooks/<slug>/` and consists of an `agent.yaml`, depth-1 subagents and steering examples for headless deployment, meaning it runs without an interactive session. The template references the same system prompt and skills as its plugin counterpart.

Deployment is handled by `scripts/deploy-managed-agent.sh`, which takes four steps: it resolves file references, uploads skills, creates leaf-worker subagents, and POSTs the orchestrator to `/v1/agents`. A call for the diligence agent looks like this:

```bash
scripts/deploy-managed-agent.sh diligence-grid
```